A developer at a logistics company has the Anthropic C# SDK installed and wants a hosted agent that reconciles shipping manifests. She types `client.Agents` in her editor, gets no completion, and starts writing a helper that attaches a beta header to every request by hand.

The helper is unnecessary. Claude Managed Agents is a beta feature, and in the C# SDK its methods sit under `client.Beta`. Agents are reached through `client.Beta.Agents`, environments through `client.Beta.Environments`, and sessions through `client.Beta.Sessions`. Each of these methods adds the required beta header itself, so she can delete her header code and call them directly:

```csharp
using Anthropic.Models.Beta.Sessions;

var session = await client.Beta.Sessions.Create(new()
{
    Agent = agent.ID,
    EnvironmentID = environment.ID,
});
```

In this call, `agent` and `environment` are objects she created earlier through the other two resources.